A credit analyst takes a memo process she used to run manually and packages it as a Claude skill, embedding her firm's approval flow, credit policy and template. Colleagues across the organization can start using the result right away. Anthropic offers this illustrative case to show what it means when pilot champions begin building skills of their own, which the Claude adoption roadmap in "Claude for the financial industry" calls a strong signal of a working pilot.